"How to control costs and show ROI for Claude Code on Google Cloud", an on-demand webinar on claude.com, is a pre-recorded event: it rebroadcasts a session held on 1 September. Two speakers are featured. Roy Arsan works in Applied AI at Anthropic, and Ivan Nardini is a Developer Relations Engineer (AI/ML) at Google Cloud.